# Worked Example: Starting a Decision Doc with the doc-coauthoring Skill

This example follows the instructions of the doc-coauthoring skill from Anthropic's anthropics/skills repository through the opening of an imagined session.

**The trigger.** A user says they need to write up a decision doc. That request meets two of the skill's trigger conditions: "write up" is a mention of writing documentation, alongside "write a doc", "draft a proposal" and "create a spec", and "decision doc" is a named doc type, alongside "PRD", "design doc" and "RFC". The third condition, which needs no particular phrase, is that the user seems to be starting a substantial writing task.

**The offer.** Under the skill, Claude offers the workflow before starting it. It explains the stages (Context Gathering, Refinement & Structure, Reader Testing) and notes that the approach helps ensure the doc works well when others read it, including when they paste it into Claude. It then asks whether the user wants the workflow or freeform work. This user accepts, so Stage 1 begins; a refusal would have meant working freeform.

**The opening questions.** Claude asks for meta-context, meaning facts about the document itself:

1. What type of document is this? (e.g., technical spec, decision doc, proposal)
2. Who's the primary audience?
3. What's the desired impact when someone reads this?
4. Is there a template or specific format to follow?
5. Any other constraints or context to know?

The user is told that shorthand or an information dump is fine.

**The template.** Because the user mentioned a doc type, Claude asks whether they have a template document to share. This user supplies a link to a shared document, so Claude fetches it with the appropriate integration. Had the user provided a file, Claude would have read the file.